A data engineer has working code that she wants to contribute as a teaching notebook to the Claude Cookbooks, the anthropics/claude-cookbooks repository on GitHub, and she is unsure how to arrange it from top to bottom. The layout she needs is in `.claude/skills/cookbook-audit/style_guide.md`, the style guide of the repository's cookbook-audit skill. It divides a cookbook notebook into four parts, in this order: Introduction, Prerequisites & Setup, Core Cookbook Sections and Conclusion. She opens with the problem being solved and her learning objectives. Next she lists the software and knowledge that a reader needs and gives the setup steps. Each feature or concept then gets its own core section that teaches through demonstration. She finishes with a conclusion that maps back to the objectives and points readers to further reading, links or ideas.